**How do I switch file creation on or off in the Claude phone app?**

On the Free, Pro, Max and Ultra plans, the steps are the same in Claude for iOS and Claude for Android:

1. Open the side menu.
2. Tap the gear to open Settings. You may see your initials or your photo there instead, and tapping that does the same thing.
3. Select "Capabilities."
4. Toggle Code execution and file creation on or off.

That toggle controls the feature that lets Claude run code in a conversation to make Excel spreadsheets, PowerPoint presentations, Word documents and PDF files.